**How to write a Claude Code plugin command that calls an MCP tool**

These steps follow the tool-usage reference in the mcp-integration skill of the plugin-dev toolkit (anthropics/claude-plugins-official). They assume the plugin already has an MCP (Model Context Protocol) server configured.

1. **Look up the tool.** Run `/mcp` in Claude Code. The output shows all available servers, the tools that each server offers, tool schemas and descriptions, and the full names needed for configuration.

2. **Pre-allow it.** Frontmatter is the block between `---` lines at the top of the command file. Put the tool's full name in the frontmatter's `allowed-tools` array. When a command needs more than one tool, list them in the same array with commas between them.

3. **Name the tool again in the instructions.** The reference's example commands spell out the complete tool name inside numbered steps in the body, in addition to `allowed-tools`. Their flow is to gather details from the user, call the tool with those details, and confirm the result.

```markdown
---
description: Create a new Asana task
allowed-tools: [
  "mcp__plugin_asana_asana__asana_create_task"
]
---

# Create Task Command

To create a task:
1. Gather task details from user
2. Use mcp__plugin_asana_asana__asana_create_task with the details
3. Confirm creation to user
```

4. **Add validation.** For a command that makes one call, the reference offers the simple tool call pattern. The command checks that the user supplied the required fields, passes the validated data to the tool, looks for errors, and then displays a confirmation:

```markdown
Steps:
1. Validate user provided required fields
2. Call mcp__plugin_api_server__create_item with validated data
3. Check for errors
4. Display confirmation
```